`"diagnostics": null` in a Claude API response does not by itself show that two requests matched. Cache diagnostics, the feature that compares consecutive requests to explain prompt cache misses, leaves the field `null` in three situations. The request may have omitted the `diagnostics` object altogether. It may have passed `previous_message_id` as `null`, as on a first turn, so there was nothing to compare. Or the comparison ran and found no divergence before the last cache breakpoint. What the request sent determines which of the three meanings applies.